**My connector uses OAuth, and people have to log in the second they add it to Claude, even if they only want to browse. Is there a way to delay the login?**

Yes, and the pattern is called lazy authentication, or sometimes mixed auth. Prompting at the moment someone adds the connector is the normal behavior for a Claude connector with OAuth sign-in. An MCP server built for lazy authentication changes that order: Claude can connect, fetch the tool list, and call any tool that doesn't need the person's account right away. The OAuth sign-in is requested only at the point where Claude calls a tool that does need the account. Someone who only uses the account-free tools can start working without signing in first.